A workflow read in Claude Managed Agents (beta) means asking the agent to print the dynamic workflow it wrote, which is the plan of phases and threads behind a workflow run. The request is a paid turn in the session. Three everyday jobs do not call for it: following a run as it goes, reporting the run's result, and reporting the run's cost. The read belongs to other work, chiefly improving the quality, cost or speed of a run that has already happened.